Managing directory backup routing rules in Zoom Phone means listing, getting, adding, updating and deleting them, and each action has a separate OAuth scope. Two are read scopes, one for the list and one for a single rule. An unsuffixed form is not listed for any of the five. The Routing Rules table in the Zoom plugin's granular scopes reference shows these `:master` strings, along with `:admin` counterparts:

```
phone:read:list_routing_rules:master
phone:read:routing_rule:master
phone:write:routing_rule:master
phone:update:routing_rule:master
phone:delete:routing_rule:master
```